**An occasional slow turn in a screenshot-heavy session**

A QA engineer named Priya feeds Claude Code a screenshot after each visual test. Most replies come quickly, but every so often one turn drags, and then the speed returns to normal.

The pattern comes from prompt caching, where the API reuses the unchanged start of a request, called the prefix, and processes only what follows it. When a request would pass the API's limit on the number of images and PDFs, or Claude Code's cap on their total size, Claude Code removes a batch of older ones. That removal changes the messages that held them, so the next request reprocesses the conversation from the earliest of those messages onward. Since Claude Code removes a whole batch at once, Priya gets one slower turn per batch instead of one with each new screenshot. Claude can't see removed images, so she shares again any that it still needs.